An energy utility's AI trial is ending next month, and the chief of staff is preparing the handover to the teams that will run it for good. He has a pile of unresolved choices, no dates attached to them, and several executives who each assume someone else will decide.

Anthropic and Accenture's guide "Deploying AI from pilot to production", introduced in an Anthropic article on September 14, 2026, includes a transition blueprint for this move. The blueprint lays out three things: what to decide, when to decide it, and who needs to own each decision. Those match the three gaps in the chief of staff's handover. The blueprint sits alongside the guide's seven considerations, which are settled in chronological order before the pilot begins, during the pilot phase, and in production.